Anthropic's browser use tool, which lets Claude navigate, read, and interact with webpages in a browser that your application runs, carries two data handling ratings that do not match. For zero data retention (ZDR), the rating is "Eligible," with restrictions that apply to Covered Models. For HIPAA, the rating is "Not eligible," and the tool is not covered under HIPAA readiness. ZDR eligibility therefore does not imply HIPAA eligibility for this Claude Platform tool, and each status has to be read separately.